# Worked example: collecting files from a backgrounded MCP tool call

A TypeScript Agent SDK app exposes an MCP tool that generates report files and takes a long time. Claude Code moves the call to the background, and the app must still list the files.

**The placeholder.** The call's `tool_result` block holds only a placeholder. The app stores the call's ID in a `pending` set and waits.

**The real result.** It arrives as an `SDKTaskNotificationMessage` (`type: "system"`, `subtype: "task_notification"`), and the app pairs it with the call by comparing `tool_use_id`.

```typescript
const pending = new Set<string>(); // IDs of backgrounded MCP tool calls

function onNotification(n: SDKTaskNotificationMessage) {
  if (!n.tool_use_id || !pending.delete(n.tool_use_id)) return;
  if (n.status !== "completed") return;
  for (const link of n.resource_links ?? []) {
    console.log(link.name, link.uri);
  }
}
```

**The files.** On a `completed` notification, `resource_links` lists files the tool returned by reference. Each entry is an `SDKMcpResourceLink` with a `uri` and a `name`. The list shares its limits with `tool_use_result.resourceLinks`: 50 links and 64 KiB. The `?? []` is needed because Claude Code omits the field when the result had no links, and also for tasks that aren't MCP tool calls. The field requires Agent SDK v0.3.257 or later.

**The model's view.** When Claude Code sends a task notification to the model, it puts a notice in front stating that such notifications are automated events. The `scheduled-trigger` subkind gets a different notice, which also presents the delivery as an assigned task.

**Labeling the turn.** The app recognizes a task-notification turn from the `SDKResultMessage`: `origin.kind === "task-notification"` identifies it, and `origin.subkind` names what raised it.